Copy-pasting meeting summaries and switching context are two chores that one Claude marketplace listing says its plugin removes. The same listing also promises "better outputs, faster". These statements are claims made by the listing on claude.com for Fathom, a plugin that gives Claude access to a user's meeting summaries, transcripts and action items.